**Who does what? Dividing responsibility in an advisor call**

The advisor tool (beta on the Messages API, header `advisor-tool-2026-03-01`) lets a cheaper executor model get strategic guidance from a more intelligent advisor model. Four parties are involved, and each has a narrow job.

*Your application* sends a `/v1/messages` request that includes the advisor tool and waits for the response. It does not relay anything between the two models. A second request is required only when a turn pauses in the middle of a call and has to be resumed.

*The executor model* owns the timing. It treats the advisor like any tool on its list and calls it when it determines the moment has come. The call is a `server_tool_use` block with `name: "advisor"` and nothing in `input`.

*Anthropic's server* fills that gap. It supplies the context and runs the advisor model in its own inference pass, all before the original request finishes.

*The advisor model* reads and advises. It is given no tools, and context management does not apply to it. Its system prompt comes from Anthropic, while yours is visible to it as part of the quoted transcript.

This division explains the cost profile. Since the executor does the work and the advisor only guides, most token generation happens at executor-model rates, while quality can come close to that of the advisor model running solo. The improvement shrinks when the executor is nearly as capable as the advisor, and outcomes are task-dependent, so measure the pairing on your own workload.